Amazon Bedrock, Microsoft Foundry, and Claude Models on Google Cloud (Google managed) each use their own container to keep customers eligible for zero data retention (ZDR) apart from ineligible ones on covered models. Bedrock uses a separate AWS account per group, and the Anthropic account team receives each group's account IDs. Foundry uses a separate Azure subscription per group, with eligible customers in one that has Legacy ZDR, and the team receives the subscription IDs. Google managed uses a separate Google Cloud project per group, and the team receives the project numbers along with which group each project serves.